**I'm new to this and see `allowedPluginMarketplaces` mentioned for MDM, but we configure Claude Desktop with a JSON file. How do I write a hosted marketplace there?**

In JSON configuration, for a local file or bootstrap remote configuration, marketplaces go in the `marketplaces` array under `plugins`. Claude Desktop v1.32352.0 (2026-08-17) introduced `url` marketplaces in beta, and gave them this form:

```json
{
  "plugins": {
    "marketplaces": [
      {
        "source": "url",
        "url": "<string>",
        "manifestSha256": "<string>",
        "credentialKind": "<anonymous|userGit|credentialHelper|inferenceCredential>"
      }
    ]
  }
}
```

`url` is the address of the hosted `marketplace.json`, and `manifestSha256` is that file's SHA-256, required when `installationPreference` is `auto_install` or `required`. `credentialKind` listed four values: `anonymous`, `userGit`, `credentialHelper` and `inferenceCredential`. The last one is for marketplaces on the inference gateway's own origin.